**Writing up our threat model. Which MCP tunnel controls sit on Anthropic's side of the line?**

Three controls do. MCP tunnels on Claude Platform, a research preview that connects a workspace to your private Model Context Protocol (MCP) servers, follow a shared responsibility model. In that model, Anthropic runs tunnel access control. It also validates your CA certificate before it connects to your proxy, the routing component that runs inside your network and sends each request to the right MCP server. Finally, Anthropic ensures that Claude only sends requests to tunnels that your organization owns. Put items such as server certificate renewal, OAuth on each MCP server, and protection of tunnel tokens and TLS private keys in your organization's column.